# Reference card: filling in a `tool_result` for computer use

For applications that answer `computer_toolset_20260801` calls on the Claude Messages API. Member tools are the toolset's individual actions, and Claude often sends several in one response as a batch.

**Rules for every result**

- All results for a turn go in the next `user` message, one for each `tool_use` block.
- `tool_use_id` matches the result to its call.
- `toolset_name` repeats the call's value. The API rejects a member result that is missing `"toolset_name": "computer"` or that names another toolset.

**The action succeeded**

| Member | `content` |
|---|---|
| `screenshot`, `zoom` | An image |
| `cursor_position` | The coordinates, as text |
| Others, such as `left_click` and `type` | A short acknowledgment: `[{"type": "text", "text": "OK"}]` |

An image block has this shape:

```json
{"type": "image",
 "source": {"type": "base64", "media_type": "image/png", "data": "iVBORw0KGgo..."}}
```

**The action failed**

Set `is_error: true` and describe in text what went wrong. The wording is the application's own. Do not run the remaining blocks.

**The action was skipped because an earlier one failed**

Set `is_error: true` and use the fixed halt text, character for character:

```json
{
  "type": "tool_result",
  "tool_use_id": "toolu_01Xf5W1sD8Q9aBcJ7kLmN2pQ",
  "toolset_name": "computer",
  "is_error": true,
  "content": "Not executed: an earlier computer action in this turn failed."
}
```

The browser use tool has a separate halt text, so this string is for computer actions.

**Why the three outcomes stay distinct**

When a batch fails partway, actions that ran before the failure keep their normal results. A model such as `claude-opus-5-6` reads from the reply which actions worked, which one broke and which never ran, and it replans on the following turn.